# Code Review: A Bearer Credential for a Claude Tag Bundle

This Python SDK change adds a `bearer` credential through the Claude Tag API (beta, Claude Enterprise organizations only). A `bearer` credential inserts HTTP headers into Claude's requests, overriding any that share a name.

```python
credential = client.beta.organization.claude_tag.bundles.credentials.create(
    "capp_011CZkZjLP1cWxj5EtMmdgbq",
    display_name="Inventory\nservice",
    allowed_hosts=["api.example.com"],
    auth={
        "type": "bearer",
        "headers": [
            {"name": "Authorization", "value": "YOUR_TOKEN "},
            {"name": "authorization", "value": "Bearer YOUR_TOKEN"},
            {"name": "Host", "value": "api.example.com"},
        ],
    },
)
```

**Display name.** The newline breaks the rule that `display_name` is a single line. Use `"Inventory service"`. Blank names and names containing `sk-ant-` are also refused.

**First header.** The trailing space is invalid. The value also lacks the scheme that the second entry shows, and `value` must be the whole header value.

**Second header.** The API compares names without regard to case, so this duplicates the first entry. Keep only one.

**Third header.** `Host` can't be set. The same goes for `Connection`, `Content-Length`, `Keep-Alive`, `TE`, `Trailer`, `Transfer-Encoding`, `Upgrade`, and every `Proxy-` header.

The corrected `auth` argument is:

```python
auth={
    "type": "bearer",
    "headers": [{"name": "Authorization", "value": "Bearer YOUR_TOKEN"}],
}
```

**Reach.** All required fields (`display_name`, `allowed_hosts`, `auth`) are present. With no `path_prefixes`, though, every path on the host gets the token. Add that list of strings if only some paths need it.

**If the header name changes later.** Moving the token to a custom header won't let Claude supply its own `Authorization` value. On a matching request, Claude Tag removes that header regardless of which header the credential uses.